**Cancelled versus killed `EnvironmentWorker`**

`EnvironmentWorker`, the Python, TypeScript or Go SDK worker for self-hosted Claude Managed Agents environments, treats memory stores differently depending on how it is stopped in the middle of a session. If it is cancelled, it skips the final memory sync, yet it still uploads the changed files and removes the store directories. If it is killed, no teardown runs at all, so neither the upload nor the cleanup takes place.